Three engineers at a grant-writing startup each want the Claude API to discard stale reasoning rather than fail. Ana is measuring how often it happens. Ben's code replaces older turns with a summary it wrote. Chidi's code rewrites a timestamp in an old message every turn, and he would like the errors gone for good.

All three mean `prefix_mismatch_behavior: "drop_block"`, the preserved-thinking option that drops a replayed `thinking` block when the history before it changed. Ana's measurement is a legitimate use, and so is Ben's planned drop after his own summary.

Chidi may use it only as a recorded stopgap while he fixes the timestamp rewrite. The setting keeps requests succeeding but does not fix the edit, so it should not stay on to hide a change his code keeps making. Dropping also invalidates the prompt cache from the first dropped block onward.